**Request IDs: the refusal's and the retry's**

Request IDs, two of them, are what a developer passes to support for a fallback credit issue on Claude Platform. The first belongs to the request that was refused and the second to the retry on another model that presented the refusal's credit token. Fallback credit is a beta feature, turned on with the `fallback-credit-2026-07-01` header, and a request for help with it should contain both IDs rather than only the one from the failing retry.